A log-investigation agent built on the Claude API helps on-call engineers trace outages. Its developer priced it by looking at the first request of a task, and the real bill turned out far higher. During a task the agent fetches one large log excerpt after another.

For an agent loop, where the application calls the model repeatedly and feeds back tool results, a code-based cost estimate checks two things. How many turns deep does the loop run? Do bulky tool results accumulate across those turns?

The developer reads the loop and sees that every excerpt is appended to the history and stays there until the task ends, so later requests carry all the earlier logs. He records the typical depth and the accumulation in the cost profile. Spend on Claude Platform is judged per completed task, so the estimate has to cover the whole loop.